Amara, a site reliability engineer, grouped Claude Code's telemetry by plugin name and found one enormous bucket called `third-party`. She searched for a plugin with that name and found none.

That value is a placeholder. In the OpenTelemetry plugin loaded event that Claude Code exports to an organization's backend, plugins from the official marketplace tier keep their real plugin and marketplace names. For the community and third-party tiers, both `plugin.name` and `marketplace.name` are the literal string `third-party`. Community plugins fall into that bucket too, despite having a tier of their own. To get the real names into this event, Amara sets:

```shell
OTEL_LOG_TOOL_DETAILS=1
```

Without that setting, the bucket mixes every non-official plugin together, so grouping by `plugin.name` cannot tell them apart.